An application can discover its Claude API maximums directly from a response. The most input tokens permitted within any rate limit period is found in `anthropic-ratelimit-input-tokens-limit`, and the most output tokens in `anthropic-ratelimit-output-tokens-limit`. The highest request count for any such period is held by `anthropic-ratelimit-requests-limit`. A fourth ceiling, the maximum tokens allowed within any rate limit period, comes from `anthropic-ratelimit-tokens-limit`.